Unformatted ticks and zero-filled perf columns are two symptoms in the claude-api skill's full eval viewer that signal a missing piece. Y-axis ticks on the Summary chart should be short, readable numbers, so a tick like `6.838607594936709` means a formatter is missing. Each perf column should carry a non-trivial value, so one full of `$0.000` or `0` means the eval runner did not emit that field.